Soil test results reach a farm cooperative through a laboratory's web portal, and an agronomist copies them out by hand. The cooperative's developer uses Microsoft Foundry hosted on Azure, has heard that "Foundry supports Claude Opus 5.6 for this," and plans a browsing agent around it.

The feature is right: the browser toolset in the Python and TypeScript SDKs lets Claude navigate and read pages through a driver the developer supplies. The model claim applies to the other hosting. On Microsoft Foundry (hosted on Azure), the browser and computer use SDK toolsets are in beta through the Messages API for seven models: Claude Opus 5.5, 5 and 4.8, Claude Sonnet 5.6, 5.5 and 5, and Claude Haiku 5.5.

Claude Opus 5.6, Claude Fable models and Claude Mythos models appear only on the wider list for Microsoft Foundry (hosted on Anthropic). On Azure hosting, Claude Opus 5.5 is a listed alternative.